On-demand discovery and loading of tools is available to applications that call the Claude API. Take an assistant that is asked a question and needs some particular tool to answer it: Claude can look for a suitable tool at that point, load it, and go on with the task. Claude Platform provides this behavior through the tool search tool. What it finds is tools, whereas web search finds web results and web fetch reads the content of specific URLs.